`onprem-inference` is an example Kubernetes federation rule for Claude API Workload Identity Federation (WIF). Beyond `match`, it references its federation issuer through `issuer_id`, maps tokens to an Anthropic service account through `target`, and sets a workspace, an OAuth scope and a token lifetime of 3600 seconds:

```json
{
  "name": "onprem-inference",
  "issuer_id": "fdis_...",
  "match": {
    "subject_prefix": "system:serviceaccount:inference:inference-worker",
    "audience": "https://api.anthropic.com"
  },
  "target": {
    "type": "service_account",
    "service_account_id": "svac_..."
  },
  "workspace_id": "wrkspc_...",
  "oauth_scope": "workspace:developer",
  "token_lifetime_seconds": 3600
}
```